# Questions and Answers: Claude's Part and the Author's Part in MCP Calls

These answers concern Claude Code plugin commands that use MCP (Model Context Protocol) tools. They follow the tool-usage guide in the mcp-integration skill of Anthropic's plugin-dev toolkit.

**Who builds the parameters for a tool call?** Claude does, according to the guide: it structures the call automatically from the tool's schema, the definition of the tool's parameters. The guide illustrates the internal result as an object with two parts. One is `toolName`, holding a full name such as `mcp__plugin_asana_asana__asana_create_task`. The other is `input`, an object holding parameters such as `name`, `notes` and `workspace`.

**Who arranges parallel calls?** The guide says Claude handles this automatically as well. Parallel calling is for tools that do not depend on each other, and its example uses `mcp__plugin_api_server__get_project`, `mcp__plugin_api_server__get_users` and `mcp__plugin_api_server__get_tags`. The command's steps wait for all of them to complete and then combine the results.

**How does a command avoid repeating a costly call?** The author writes caching into the steps:

```markdown
Steps:
1. Call expensive MCP operation: mcp__plugin_api_server__analyze
2. Store results in variable for reuse
3. Use cached results for subsequent operations
4. Only re-fetch if data changes
```

**How does the author check that it all works?** Local testing has five steps. The MCP server is configured in `.mcp.json`, and the plugin is installed locally in `.claude-plugin/`. Running `/mcp` verifies that the tools are available. The author then tests the command that uses them and reads the debug output from `claude --debug`.